**How does crm-autopilot avoid making a second copy of a contact I already have?**

Two habits do the work. Anthropic's `crm-autopilot` skill, part of the small-business plugin, tells Claude to always normalize an email address to lowercase before looking it up in HubSpot, because the skill's gotchas reference says HubSpot matches on exact email and treats case variants as different people. It also tells Claude to announce a new contact before writing it, so the owner can catch a miss. The reference's good example reads: "Searched HubSpot for `sarah.lin@acme.com` (case-insensitive) — no match. Creating new contact: Sarah Lin (sarah.lin@acme.com). Announcing before write."